**Settings changes apply to later PR Steward starts**

After you change your personal options on claude.ai for Claude Code's GitHub pull request agent, expect the new values to take effect on starts that come after the change. The reason is when the settings in **Settings > Code** are read: the agent, PR Steward, picks them up as it starts on a pull request that you opened.